# Writing the functions you plug into the Managed Agents reference loop

The Python reference custom tool loop for Claude Managed Agents leaves two functions to you: `call_tool(name, input)` executes a tool, and `approved_by_user(name, input)` asks a person about a call whose `evaluated_permission` is `"ask"`. Consider a tool that opens support tickets.

**Declare both with `async def`.** The loop works on several calls side by side and awaits each function.

**Make `call_tool` repeatable.** The loop survives reconnects and restarts by rebuilding call state from the session's events, which the simple streaming loop cannot do. The cost is that a tool in progress when the process died is run again. The ticket tool should check for an existing ticket before creating one.

**Expect the prompt to close early.** Another client, or a previous run of your process, can approve the call, and an allow ends a prompt that is still showing. A script holding an API key, a Claude API access token or a self-hosted worker's cloud credentials can self-approve by the same route.

**Add a record if scripts can reach those credentials.** Save the answer before sending it. Here `save_answer` and `saved_allow` are your own storage functions, and `send` is the loop's retrying wrapper around `sessions.events.send`:

```python
async def confirm(call) -> None:
    approved = await approved_by_user(call.name, call.input)
    await save_answer(call.id, approved)
    await send(
        {
            "type": "user.tool_confirmation",
            "tool_use_id": call.id,
            "result": "allow" if approved else "deny",
        }
    )


async def may_run(call) -> bool:
    if call.evaluated_permission == "ask":
        return await saved_allow(call.id)
    return call.evaluated_permission == "allow"
```

Check `may_run` before `call_tool`, so that an `ask` call executes only when your stored answer permits it.